# Worked Example: Changing Where a Vault Credential's Secret Is Substituted

A vault credential in the beta Claude API has injection locations, which are the parts of an outbound request where a placeholder is swapped for the secret value. This example follows one credential's locations through two proposed changes.

The credential is read and updated at the same path, with `GET` for retrieval and `POST` for the update. A `DELETE` on that path would delete it.

```
GET  /v1/vaults/{vault_id}/credentials/{credential_id}
POST /v1/vaults/{vault_id}/credentials/{credential_id}
```

**Starting state.** A `BetaManagedAgentsInjectionLocationResponse` object reports the current locations. Its `body` boolean says whether the placeholder is substituted in the request body, and its `header` boolean says the same for request header values. Suppose both are on:

```json
{"body": true, "header": true}
```

**First change.** To stop substitution in the body, a `BetaManagedAgentsInjectionLocationUpdateParams` object needs only one of its two optional booleans:

```json
{"body": false}
```

Because `header` was left out, it stays at its current setting. The locations are now:

```json
{"body": false, "header": true}
```

**Second change.** Consider turning off the header next:

```json
{"header": false}
```

The omitted `body` would remain `false`, so neither location would be enabled. That breaks the requirement that at least one location be enabled after the change. Moving substitution from headers to the body satisfies the requirement when both fields are set together:

```json
{"body": true, "header": false}
```